**How can I tell whether my file store config actually works?**

*Just configured storage for the Files API on self-hosted Claude Managed Agents. Any way to verify it besides trying an upload?*

Yes. Each server tests its file store when it starts and logs the result. On Kubernetes, print it with:

```bash
kubectl -n cma-server logs -l anthropic.com/role=server --tail=-1 | grep 'file store'
```

On Docker Compose, use:

```bash
docker compose logs cma-server | grep 'file store'
```

A ready store logs `the file store works: the server wrote, read and deleted an object`. A broken one logs `the file store failed its check`, and the `error` field on that same line names the cause. When you see neither message, read the logs to check that the server started at all. The Files API is in preview on self-hosted servers.